**Should splitting into subagents be my first move on a complexity error?**

*Got `Schema is too complex for compilation.` and my instinct is to break the agent into subagents right away. Reasonable?*

Splitting is the last of three strategies, so try the other two first. For a Claude structured outputs request that returns that message or hits the complexity limits, the order is:

1. Mark only critical tools as strict, meaning those where a schema violation causes real problems.
2. Simplify nested structures, flattening them where possible.
3. Split many strict tools across separate requests or subagents.

One more step applies on Claude 5.5 and earlier models: also reduce optional parameters. If a valid schema still has persistent issues, contact Claude support with the schema definition.